**Design note: data handling for personal accounts in Claude's Microsoft 365 connector**

*Scope.* This note covers personal Microsoft accounts, such as Outlook.com, Hotmail, Live, or MSN, which can be connected on Free, Pro, Max, and Ultra plans and aren't offered on Team and Enterprise plans.

*Retrieval.* The connector fetches data on demand, and it keeps no cache of file content.

*Copies of originals.* No caching does not mean that a file can never exist outside Microsoft 365. For some files and email attachments, Claude can ask the connector for the original and save a copy elsewhere: either in the cloud environment or on the computer where Claude is running. This capability is being rolled out gradually, so not everyone has it.

*Where content ends up.* The original messages and files remain in the person's Microsoft account. Whatever Claude retrieves from them, however, becomes part of the chat. The results of tool calls, meaning the data a connector tool returns to Claude, are retained in stored chats.

*Credentials.* Anthropic's backend infrastructure encrypts and manages the credentials for the connection. Passwords are neither seen nor stored by the connector.

*Certifications.* Anthropic has SOC 2 Type II, with an annual audit, and is ISO 27001 certified. A DPA is available on Team and Enterprise plans, which are the two plans where the personal account option isn't shown.